Claude Platform OAuth is classed as a Beta Service, and Linked billing (customers paying for a product's Claude usage from their own organization) is one of its features. Beta Service means prerelease software. Anthropic provides it under the developer's agreement with Anthropic, for example the Commercial Terms of Service, together with the Service Specific Terms. During the beta its endpoints, parameters, and behavior can change, and it might not be suitable for production use.